**Question:** What's the blast radius of enabling Enterprise Frontier Safeguards on a single workspace? I assume nothing changes outside it.

**Answer:** One effect does reach beyond it. When your company sets up its Claude Platform organization to offer Enterprise Frontier Safeguards (EFS) to customers, turning EFS on for a workspace switches off Anthropic Human Review. That is the review an Anthropic team performs on whatever safety monitoring finds. It happens whether the workspace is newly created or already existed.

The wider consequence follows from that change: with Human Review turned off, Claude Code data sharing in the Development Partner Program ends for your entire organization. If your organization takes part in that program, expect the sharing to stop across all of it, not only in the EFS workspace.